**Q: Event queries, loops, lookup files: does the CrowdStrike Falcon Fusion plugin support them?**

All three are supported by the CrowdStrike Falcon Fusion plugin in the Claude marketplace. For event data, it handles schemaless event queries using CQL/FQL. For control flow within a Falcon Fusion workflow, it handles loop and conditional patterns. It also works with Falcon Next-Gen SIEM lookup files, which are used for threat hunting enrichment through CQL `match()` queries. Lookup file management is one of the plugin's five specialized skills, next to orchestration, authoring, deployment and execution.